**The `read:compliance_org_data` scope and connectors**

`read:compliance_org_data` is a scope on a Compliance Access Key. On December 9, 2026, a key with that scope became able to read an organization's connectors and connector requests through the Connectors API, which belongs to the Admin API and was in beta for Claude Enterprise organizations. Decisions made with Enterprise Admin API keys, meaning approvals, denials and blocks, are recorded in the Compliance API Activity Feed.